**Looking at a paused deployment, how can I tell whether a colleague stopped it or the platform did?**

Read `paused_reason` on the deployment. In Claude Managed Agents scheduled deployments (beta, header `managed-agents-2026-04-01`), a pause requested through `client.beta.deployments.pause(id)` sets:

```json
"paused_reason": {"type": "manual"}
```

When the platform pauses the deployment because a trigger hit an unrecoverable session-creation error, `paused_reason.error.type` mirrors the `error.type` of the failed run. An archived environment gives `environment_archived_error`, an archived vault gives `vault_archived_error`, and a missing vault gives `vault_not_found_error`.

For an error pause, the failed deployment run record also has an `error.message` with details, such as which environment is archived. Fix that resource or update the deployment to use another one before unpausing. Unpausing clears `paused_reason`.